A summarizer for documents or podcasts is non-promptable on Claude Platform when its whole job is summarizing whatever the end customer links to, with nothing else on offer. The same product is promptable when an end customer can put instructions in the file or episode and Claude follows them. Both parts of that condition matter: the customer can place the instructions, and Claude acts on them. Classification depends on what end customers can do.